**Worked example: four startup problems in the CopilotKit finance demo**

Suppose a developer clones anthropics/claude-quickstarts, enters `managed-agents/copilot-kit-ag-ui`, and tries to start the finance assistant, a chat app built on a Claude Managed Agent and CopilotKit. Each problem below has a documented cause.

**First attempt.** The server boots with `No agent configured`. The directory holds no `claude-lock.json`, the file that stores the provisioned IDs, because `ant apply agents environments` was never run there. The alternative, the variables `ANTHROPIC_ENVIRONMENT_ID`, `ANTHROPIC_AGENT_ID` and `ANTHROPIC_AGENT_VERSION`, is not set either. The developer runs the provisioning command.

**Second attempt.** Another program occupies the server's port. The developer sets `PORT` for the server and, because this is dev mode, also edits the proxy target in `web/vite.config.ts`, which ships pointing at :8787. Had the conflict been on the web side, Vite would have chosen the next free port without help, and the printed URL would have been different.

**Third attempt.** With the other program stopped and the defaults restored, the page loads but the chat reports errors. The Vite dev proxy passes `/api/copilotkit` on to the server on :8787, so the developer reads that server's logs.

**Fourth attempt.** An `instanceof` error mentioning Observable turns up. The cause is more than one copy of `rxjs` in the dependency tree. The developer reinstalls from the workspace root, where the `overrides` pin in `package.json` takes effect:

```sh
npm install
```